**The budget pause and its status events**

The budget pause begins when a Claude Managed Agents session (beta) reaches its budget: every open dynamic workflow run pauses without closing. Each run that wasn't idle already gets a `workflow_run.status_idle`. A model request that was in flight can still start a run during the pause, and that run might report `workflow_run.status_idle` first, with no `status_running` ahead of it. Pausing isn't limited to once per run; across repeated pauses and resumes, `status_running` and `workflow_run.status_idle` alternate.